The Modern Web Guidance skill, part of a Claude marketplace plugin for coding agents, sorts web features into two groups. Features classed as "Baseline Widely available" need no fallbacks, meaning no alternative for browsers that lack the feature. Newer features require progressive enhancement, in which the feature is layered on top of a version that works without it. The skill provides nuanced fallback recommendations for each.